A session that can't start after dynamic workflows (beta) were disabled on a self-hosted Claude Managed Agents server may be using an agent that still has workflows. Two preparations ahead of the server change keep agents working. Owners disable workflows in each affected agent's workflow settings, and the creators of clients or scheduled deployments on an earlier agent version move to the new one. The agents to look for are those with the multiagent type `multiagent_20261001`.